**Running Claude Code through AWS: which variable to set**

A team that reaches Claude through Amazon has three provider options in Claude Code, and an environment variable selects each. For Claude Platform on AWS, the variable is `CLAUDE_CODE_USE_ANTHROPIC_AWS`. A team on Amazon Bedrock sets `CLAUDE_CODE_USE_BEDROCK`. If the target is specifically the Mantle endpoint of Amazon Bedrock, the matching name is `CLAUDE_CODE_USE_MANTLE`. Claude Platform on AWS and Amazon Bedrock therefore have distinct variables, even though both names point to Amazon.